**GoodMem plugin: what it is**

GoodMem is a plugin in the Claude plugin marketplace that supplies memory infrastructure for AI agents. It enables storage, retrieval and semantic search over vector embeddings, which are numeric representations of content that can be compared by meaning. The plugin works through a Python SDK and a set of MCP (Model Context Protocol) tools. Together these manage embedders, spaces and memories, and a user can direct that work in natural language.